`api.anthropic.com`, `platform.claude.com`, and `claude.ai` are moving to TLS certificates that use P-384 keys. For most clients of the Claude API, nothing has to change. Two checks are still worth doing now. Confirm that the client, or any proxy in the path, supports P-384. Also remove certificate pins, which tie a client to one specific certificate, wherever they target a leaf or intermediate certificate for these hosts.